The SumUp plugin for Claude includes a decision framework that helps a developer choose the right path for integrating SumUp payments. Its marketplace listing names three situations that the framework addresses: building in-person point-of-sale (POS) apps with card readers, embedding online checkout widgets, and orchestrating payments server-side via API.